# Code review: a shared Claude Code settings file

A pull request adds this `.claude/settings.json`, the project settings file that the whole team shares:

```json
{
  "agent": "code-reviewer",
  "enabledMcpjsonServers": ["memory", "github"],
  "disabledMcpjsonServers": ["filesystem"],
  "managedMcpServers": {
    "search": { "type": "http", "url": "https://search.example.com/mcp" }
  }
}
```

**`agent`: valid here, but confirm the intent.** The key accepts the name of a built-in or custom agent and can go in any settings file. It makes the main thread run as that subagent, meaning the session takes on the system prompt, tool restrictions and model of `code-reviewer`. Sessions dispatched from `claude agents` get it as their default agent too. A teammate who needs a different agent can pass `--agent`, which outranks the key for one session.

**`enabledMcpjsonServers`: won't help on first open.** This approves the named MCP (Model Context Protocol) servers from the project's `.mcp.json`. In a folder whose trust dialog is still unaccepted, Claude Code skips this key in the shared file, for the session and also for `claude mcp list` and `claude mcp get`. User settings, managed settings and `--settings` are honored in that state. `enableAllProjectMcpServers` has the same limit.

**`disabledMcpjsonServers`: approved.** Any settings file may hold it. A session that loads this file passes over `filesystem` without a prompt.

**`managedMcpServers`: please remove.** It provides remote servers to every user, but only from the managed settings that an organization deploys, on Claude Code v2.1.259 or later. In project settings it earns a warning and is ignored, as it is in user and local settings. Even when deployed correctly, it isn't read in Claude Desktop's Cowork sessions or in that app's Code tab on a third-party deployment.